Getting at response headers works differently once you move from plain method calls to helpers in the Anthropic TypeScript SDK. A stream started with `client.messages.stream()` offers its own `.withResponse()` for that job. Code built on the beta `client.beta.messages.toolRunner()` needs SDK middleware. The reason is the return type: helpers such as these two don't produce an `APIPromise`, which is the promise most SDK methods give back, and `.asResponse()` is callable only on that kind of promise.